**Claude Code Setup plugin: what's the difference between its "MCP Servers" and "Skills" recommendations? Examples, please.**

They are two of the five categories in which the Claude Code Setup plugin recommends automations after Claude scans a codebase. MCP Servers covers external integrations. The plugin's README gives two examples, context7 for docs and Playwright for frontend. Skills covers packaged expertise, and its examples are the Plan agent and frontend-design. Frontend work therefore appears on both sides: Playwright is listed as an external integration, while frontend-design is listed as a skill. As in the other categories, Claude recommends the top 1-2 automations in each. The plugin is part of the GitHub repository anthropics/claude-plugins-official.